Guests at a ski resort ask a concierge bot about trails, and its developer pastes the latest lift wait into the instructions before each call. Since then, `usage.cache_read_input_tokens` has stayed at zero. Cache diagnostics on the Claude API, which compares a request with the previous one, reports `system_changed`: the `system` parameter differs. A timestamp, request ID or other per-request value placed in the system prompt is the typical cause. The fix is to keep the system prompt a byte-stable constant and put the changing value in the `user` message about to be sent. In the Python SDK:

```python
messages.append({"role": "user", "content": f"Lift wait: {wait} min. {question}"})
response = client.beta.messages.create(
    model="claude-opus-5-6",
    max_tokens=1024,
    cache_control={"type": "ephemeral"},
    system=SYSTEM,
    messages=messages,
    diagnostics={"previous_message_id": prev_id},
)
```

Here `SYSTEM` never changes, and `prev_id` is the previous response's `id` (`None` on the first turn).